A publisher runs a cookbook-editing assistant that should work from the manuscripts it is given. The developer's workaround has been a line in the system prompt asking the agent not to search the internet or open web pages, and he would prefer to switch those abilities off outright.

In Claude Managed Agents, used through `client.Beta` in the Go SDK, single tools within the built-in agent toolset can be disabled. The toolset's `Configs` field is a slice of `anthropic.BetaManagedAgentsAgentToolConfigParamsUnion`, where each element selects one tool and configures it. Setting `Enabled` to `anthropic.Bool(false)` turns that tool off.

```go
Tools: []anthropic.BetaAgentNewParamsToolUnion{{
    OfAgentToolset20260401: &anthropic.BetaManagedAgentsAgentToolset20260401Params{
        Configs: []anthropic.BetaManagedAgentsAgentToolConfigParamsUnion{
            {OfWebFetch: &anthropic.BetaManagedAgentsWebFetchToolConfigParams{Enabled: anthropic.Bool(false)}},
            {OfWebSearch: &anthropic.BetaManagedAgentsWebSearchToolConfigParams{Enabled: anthropic.Bool(false)}},
        },
    },
}},
```

`OfWebFetch` covers web fetch and `OfWebSearch` covers web search. With both entries in the `anthropic.BetaAgentNewParams` passed to `client.Beta.Agents.New`, the two tools are disabled in the agent's configuration.